A corrupt file, a file of the wrong kind for its block, or one that cannot be rendered causes the Claude Messages API to reject a request with status 400. The faulty image and document blocks appear in `paths`, and each should be swapped out or removed ahead of a retry. During token counting the list can be shorter, because counting halts at the first failing PDF and names that block alone. The code is `media_processing_failed`.